**Do I need to install something called System.Xml.XmlDocument for Claude Code?**

*I ran the PowerShell install command and got `The term 'System.Xml.XmlDocument' is not recognized as the name of a cmdlet`. Am I missing a component?*

The error isn't about a missing component. It means the response wasn't the Claude Code install script. When `irm` can parse what it downloads as XML, it hands back an XML object and not text. `iex` then tries to run that object's type name, `System.Xml.XmlDocument`, as a command. The real install script is PowerShell code and doesn't parse as XML, so something else came back.

The words around the type name differ by PowerShell version and system language, but the name stays constant, so match on it. Network issues, regional routing, a temporary disruption or regional unavailability can be behind it.